**Which "send message" is which?**

An indie game studio's release helper on `claude-opus-5-5` connects to GitHub, Slack and a player newsletter service. Both Slack and the newsletter service can send a message, so the developer called the functions `send_message` and `send_message_2`. More integrations are coming, and the numbering already confuses the humans reading logs.

Namespacing in tool names solves this on the Claude API. When tools span multiple services or resources, each `name` in the `tools` parameter gets the service as a prefix, as in `github_list_prs` and `slack_send_message`. The studio's second function could become `newsletter_send_message`. Prefixes keep tool selection unambiguous as the library grows, and they are especially important when using tool search. Since a name must match `^[a-zA-Z0-9_-]{1,128}$`, an underscore or hyphen works as the separator, while a dot does not.